**Q: My images have different sizes, and I'm sending several in one request with a pixel-coordinate zoom tool. What needs to go in the prompt so Claude's coordinates refer to the right one?**

Label every image with its index and its pixel dimensions. The Claude Cookbook zoom-tool recipe does this so that Claude can name the image it wants, through the tool's `image_index` parameter, and use the right coordinate space for it. In this Python excerpt, `views` holds the pre-resized copies that Claude sees and `pil_to_base64` is the recipe's encoding helper:

```python
for i, view in enumerate(views):
    content.append({"type": "text", "text": f"Image {i} ({view.width}x{view.height} pixels):"})
    content.append(
        {
            "type": "image",
            "source": {
                "type": "base64",
                "media_type": "image/png",
                "data": pil_to_base64(view),
            },
        }
    )
```

Numbering starts at 0, matching `image_index`. A closing text block states that coordinates are absolute pixels with the origin at the top-left corner.